**Q: When a user exits a Zoom Video SDK session in my iOS app, leaving the session is the whole job, isn't it? I assumed there was nothing else to do.**

Leaving is only part of it. According to the iOS Video SDK lifecycle guide in the partner-built Zoom plugin from Anthropic's knowledge-work-plugins repository, the app should also clean up two things on exit: its delegates and its session resources. The delegates are the callback receivers that the app attached when it initialized the Video SDK, before joining. The guide's flow labels its final stage "Leave and cleanup," and its operational sequence ends with "Cleanup delegates and session resources on exit."